A cloud engineer at a furniture manufacturer runs two copies of the process that launches machines for queued Claude Code sessions. He suspects that one copy keeps failing its requests to Anthropic and wants to know which.

The process is the orchestrator, the optional autoscaler in a Claude Code self-hosted environment (public beta on Team and Enterprise plans). Its poll call is named PollSpawnHints, and failures are counted by kind: `transport`, `timeout`, `5xx`, `429`, or `4xx`. The sample Prometheus alert `ClaudeOrchestratorPollErrors` sums the failure rate per pod. It fires at warning severity when the 5-minute rate stays above zero for 2 minutes, and the summary names the pod.

```yaml
- alert: ClaudeOrchestratorPollErrors
  expr: sum by (pod) (rate(claude_code_self_hosted_orchestrator_poll_errors_total[5m])) > 0
  for: 2m
  labels: {severity: warning}
  annotations:
    summary: "Orchestrator {{ $labels.pod }}: PollSpawnHints failing ({{ $value | humanize }}/s over 5m)"
```

The rule is a sample that he can tune for his fleet.